A climbing coach filmed one route in three separate takes: the start, the hard move, and the finish. She wants them stitched into a single tall video for phone screens, with something smoother than abrupt jumps between takes.

Editing and assembling videos is one of the uses named on the Claude marketplace listing for Picsart Media Studio. The example prompt given there is:

"Join these three clips into a 9:16 video with a transition on every cut."

That one sentence carries three instructions: which clips to join, the 9:16 aspect ratio (a frame taller than it is wide), and a transition at each cut. Transitions are among the plugin's built-in elements, alongside templates and looks. What the coach gets is an editable scene, so she can refine it and render it again.